Conversations exported from VS Code began to respect one more Claude Code on/off choice on November 30, 2026, when version 2.1.333 shipped. The component behind that choice also started running in four additional places: `-p` runs, the SDK, Desktop and IDE extensions. It is the built-in verbs mod, and switching it off has carried through to those exports since that release.